**`product` values on the analytics `/plugins` endpoint**

The `/plugins` endpoint in the Claude API's organization analytics reports only three values in its `product` dimension: `cowork`, `claude_code` and `chat_cowork_unified` (Chat and Cowork unified, which is Cowork's features inside claude.ai chat). Those are the only surfaces with plugin attribution. The two remaining canonical Cost & Usage product names, `chat` and `office_agent`, can appear in Get Connector Usage rows but do not occur on `/plugins`.